The MCP Antitrust Policy keeps pricing out of Model Context Protocol Project Meetings, meaning project-related or sponsored meetings, conference calls and other forums. Participants must not, in fact or appearance, discuss or exchange information on an individual company's current or projected prices, price changes, price differentials, markups, discounts, allowances, or terms and conditions of sale, including credit terms. The ban extends to data that bear on prices, such as profits, margins or cost. Industry-wide pricing policies, price levels, price changes and differentials are covered as well.